**In Claude's Enterprise Managed Auth, the `resource` parameter points at my MCP server, but the claim in the JWT points somewhere else. Accept or reject?**

Reject. In Enterprise Managed Auth (auto-connect, for Claude Team and Enterprise plans), `resource` can appear as a claim inside the identity assertion, the signed JWT that Claude presents, or as a request parameter. Your authorization server must refuse the request if either value isn't one of your servers, even when the other value is. A correct parameter doesn't excuse a foreign claim, and a correct claim doesn't excuse a foreign parameter.

Absence is a different matter: an assertion from a registered issuer should sign the right user in both with `resource` and without it. Test both mismatch directions before launch.